Suppose a developer evaluates a debugging agent built on the Claude API, and each test prompt already quotes the relevant log line, names the failing test or points to the file. High scores on those cases show that the model can read a clue it was given. They say nothing about whether it can locate that clue. Rewriting each prompt as the report a real user would plausibly send, and leaving the agent to gather the rest, repairs the measurement. Claude Platform's eval health checklist calls this rule for diagnose-or-fix cases "symptom, not investigation."